A command can look up an email address instead of spelling it out, by reading `git config user.email`, `$GIT_AUTHOR_EMAIL`, `$GIT_COMMITTER_EMAIL`, or the cloud-session variables `CCR_SESSION_ACCOUNT_EMAIL` and `CLAUDE_CODE_USER_EMAIL`. Claude Code's privacy mod treats each of these as the address, though not a `git config user.email` that sets a value. The account's literal address pairs with an identity-declaring word anywhere in the text, while these stand-ins need that word on the same line. The mod groups them as `COMPUTED_ADDRESS`.